`client.beta.files.upload` in the TypeScript SDK stores a file with the Files API and returns an object whose `id` a Claude Managed Agents (beta) session can reference. The upload comes first. The returned ID then goes into the `file_id` field of a `type: "file"` entry in `resources` when the session is created. Here `agent` is an existing agent and `envId` is an environment ID.

```ts
const file = await client.beta.files.upload({
  file: fs.createReadStream("data.csv"),
});

const session = await client.beta.sessions.create({
  agent: agent.id,
  environment_id: envId,
  resources: [
    { type: "file", file_id: file.id, mount_path: "/data.csv" }
  ],
});
```